A payer professional watching an AI-assisted prior authorization review should see each lookup as it happens. Ahead of any MCP or WebFetch call, the user is told the connector in use and the data being queried. Once results come back, a short summary of findings appears, and every MCP connector invocation is followed by a success notification. These display rules are instructions to Claude in Intake & Assessment, the first subskill of the Prior Authorization Review skill in Anthropic's anthropics/healthcare GitHub repository.